**Q: I have a script that scrapes the Claude Code terminal and looks for ⏵⏵ in the footer to detect the mode. It broke on our Linux box. What happened?**

The symbol changed. Claude Code 2.1.359, released January 5, 2027, switched the footer's mode arrows from ⏵⏵ to ►► on Windows and Linux, so a match on the old characters fails there. Don't simply swap one string for the other, though. Tools that read the screen should accept both ⏵⏵ and ►►. The change was listed only for Windows and Linux, so have your script treat either pair of arrows as the mode indicator.